Preparation for a remote MCP server connection on the Claude API has two items. A remote MCP server is a company-deployed server whose services and tools Claude reaches through the Anthropic MCP connector API. The first item is reviewing the documentation for the specific server to be used. The second is making sure the necessary authentication credentials are available. With both done, the developer follows the connection instructions the company provides. Only trusted servers should be connected, following a review of their security practices and terms.